The MCP fit checklist in the "APIs vs MCP Routing" guide of the partner-built Zoom plugin for Claude lists five situations in which to use the `zoom-mcp` skill (MCP is the Model Context Protocol):

- Building custom tools for AI models.
- Creating data integration services for AI assistants.
- Developing specialized assistants that need tool discovery.
- Extending AI capabilities with external services via MCP.
- Building enterprise AI solutions that need interoperable agent tooling.